`BetaManagedAgentsSessionAsyncToolsParams::enabled()` is the Rust SDK value that switches on async tools for a Claude Managed Agents (beta) session. The type is imported from `anthropic::types::beta::sessions`. Its value is passed to `.async_tools(...)`, a method chained onto `SessionCreateParams` after the builder's `.build()` call.

```rust
let params = SessionCreateParams::builder()
    .agent(&agent_id)
    .environment_id(&environment_id)
    .build()
    .async_tools(BetaManagedAgentsSessionAsyncToolsParams::enabled());
```